**Looking into cache behavior without a beta**

Olumide suspects that his Ruby chatbot's requests aren't using the cache as he intended. His team ships only generally available features, so he had been guessing from his own logs.

Cache diagnostics became generally available in version 1.74.0 (2026-09-28) of the Anthropic Ruby SDK. It is exposed as `diagnostics` in two places: on `MessageCreateParams`, the parameters for creating a message, and on `Message`, the message object itself. After upgrading, Olumide works with `diagnostics` in his request parameters and reads `diagnostics` on the resulting `Message`.

The same release added the `between_tools` thinking type. It also added typed event type values to the filter on the Managed Agents events list, which helps a teammate who filters agent events by type in Ruby.